**How is Claude priced, and where are current rates?**

Claude models are priced per token. Anthropic's Pricing page lists the current per-token rates for every Claude model: https://platform.claude.com/docs/en/about-claude/pricing.

Look up the specific model you call. This matters for prompt caching, the feature that reuses repeated context: the price of a cache read differs by model, so one figure won't hold across the family.

Treat per-token rates as an input to your estimate rather than the final comparison. When choosing or switching Claude models, Anthropic recommends comparing cost per completed task. In its coding tests, most upgrades to a newer model version cost less per solved task, but a newer model can raise or lower your own cost, so test it on your tasks.